Timing tolerance widens as a trial proceeds: ±1-3 days for early visits, ±3-7 days for mid-study visits, ±7-14 days for late or monthly visits, and ±14-28 days for follow-up. Before those, screening is limited to ≤28 days and the baseline visit is fixed at Day 1. Claude applies these visit windows in the Schedule of Activities table of the clinical-trial-protocol skill, which Anthropic publishes in its anthropics/healthcare GitHub repository.